Two exports of the same remote session can show an identical last-updated timestamp and yet hold different numbers of messages. In the Compliance API for Claude Enterprise, this is possible for sessions whose `product_surface` is `claude_duet`, which the remote session endpoints cover in beta. Refetching at regular intervals picks up the later messages, since a Claude Duet session can grow with no change to `updated_at`.